**Q: Surely the summary remembers my mid-chat system instruction ("always cite line numbers"), so it still applies?**

Don't count on it. With on-demand compaction on the Claude API (beta `compact-2026-09-04`), text instructions from `role: "system"` messages inside the summarized range stop applying once you adopt the `compaction` block, meaning once you send the first request that starts with it. State them again on that same request, in a system message directly after its new `user` turn. In Python, with `kept` as the turns after the summarized range:

```python
messages = [{"role": "assistant", "content": [block]}, *kept,
            {"role": "user", "content": "Now review utils.py"},
            {"role": "system", "content": "Always cite line numbers."}]
```

Leave that system message where it is on all later requests.